A real estate platform's weekly report should count renewals of security control attestations separately from edits, yet both show up as plain updates. An attestation is a person's statement about a control. The stored events were converted from `org_security_control_attestation_updated` activities, Security posture activities in Anthropic's Compliance API, to Open Cybersecurity Schema Framework (OCSF) 1.6.0.

The cause is that two `action` values, `changed` and `renewed`, share `activity_id` `3` (Update) and `type_uid` `300403`. The numeric codes alone cannot distinguish them. For that reason, Anthropic's mapping uses `action` twice: once to choose `activity_id`, and once copied unchanged into `unmapped.action`. A renewal then includes these attributes:

```json
{
  "activity_id": 3,
  "type_uid": 300403,
  "unmapped": { "action": "renewed" }
}
```

After the converter adds that copy, the report can group on `unmapped.action` and count `changed` and `renewed` separately.